**"This channel is shared among several Claude workspaces"**

Claude Tag, the Claude app for Slack, replies "This channel is shared among several Claude workspaces, so Claude cannot respond here." when a channel is shared across more than one Slack workspace in an Enterprise Grid and those workspaces are paired to different Claude organizations. Because no single organization's settings cover the channel, Claude declines. Neither the guest policy nor any setting on the channel, workspace, or **Slack** page changes this outcome.